**Onboarding memo: tool handling in our Claude support agent**

Welcome to the team. Our agent calls `claude-opus-5-6` through the Anthropic Python SDK, and these notes cover what you need before adding a tool.

Start with the SDK tool runner. It runs the tools for you and manages the `tool_use` loop, result formatting and retries, so most features need far less code than a manual loop would.

One older module still handles tools by hand. `stop_reason` is the response field that says why Claude stopped, and `tool_use` means that Claude is calling a tool:

```python
while True:
    response = client.messages.create(
        model="claude-opus-5-6",
        max_tokens=1024,
        messages=messages,
        tools=tools,
    )
    if response.stop_reason == "tool_use":
        tool_results = execute_tools(response.content)
        messages.append({"role": "assistant", "content": response.content})
        messages.append({"role": "user", "content": tool_results})
    else:
        return response
```

`execute_tools` is our own helper. Preserve the order of the two appends: Claude's `response.content` goes in first under the `assistant` role, and the results follow under the `user` role. Keep passing `tools` on each call.

Look closely at the `else` branch. The first response that stops for any reason other than `tool_use` is returned as final. With async tools, a call can still be running at that point. Neither this loop nor the tool runner supports async tools, so they need a loop built specifically for them.

The returned response might also be a `refusal`, which means that Claude declined. A refused request can be retried on a fallback model, either server-side or from our client code.

Failed requests are a different matter. HTTP 4xx and 5xx errors are not stop reasons, so handle them separately by catching `anthropic.APIStatusError` and checking `e.status_code`.